Four times the output for a quarter of the cost is the efficiency gain that Anthropic's case study attributed to a set of Claude-powered tools for marketing teams. Companies also needed less expensive outsourcing and carried lower content production overhead as a result, by the same account. The tools belong to Copy.ai, a go-to-market AI platform that helps marketers generate content.